**Explaining the startup steps again, every session**

Fatima's inventory app needs dependencies installed, three environment variables set and a launch script run. She keeps watching Claude Code work those steps out afresh.

The bundled `/run-skill-generator` skill records the recipe:

```
/run-skill-generator
```

It gets the app running from a clean environment and captures what worked: the install commands, the env vars and the launch script. It then commits the result as a per-project skill at `.claude/skills/run-<name>/`. From then on, `/run` (which launches and drives the app), `/verify` (which builds and runs it to confirm a change) and any other agent in the repo follow the recorded recipe instead of rediscovering it.

Fatima runs it once per project, and again if the build or launch process changes.